**How does the loop know which metric to study each round, and which one tells it to stop?**

Both follow from the goal you pick at the start of an eval hill-climb on a Claude-powered app. The goal sets the primary target, which is what the analyzer is pointed at in every round. It also sets the metric that the stopping condition is phrased against. In the `/claude-api hillclimb` workflow, a goal of cutting cost per request therefore aims each round's analysis at cost, and the rule for ending the climb is stated in terms of cost as well. A goal of raising the headline metric points both at that score. The same answer also turns the remaining recorded metrics into guardrails that must not regress outside noise.